**Administrator briefing: Claude Code 2.1.353**

*For teams that operate the self-hosted runner, a proxy or Code Review.*

**Breaking change in the self-hosted runner.** Git reads made without workspace trust now fail when the repository has a split index. They also refuse to search submodules. The split index can be undone with:

```bash
git update-index --no-split-index
```

**New in the self-hosted runner.** Claude Tag configurations are supported on self-hosted environments through `claude self-hosted-agent-proxy`, which is in public beta and runs on Linux. A new flag, `--hide-token-from-sandbox`, hands commands in the Bash sandbox a stand-in for the session token. The flag isn't available on Windows.

**Proxy authentication.** One change affects requests that combine `ANTHROPIC_AUTH_TOKEN` with a custom `ANTHROPIC_BASE_URL`. On those requests, the `x-api-key` header is set only by `ANTHROPIC_API_KEY`, by `apiKeyHelper` or by a custom header. If your proxy starts answering 401, configure one of the three.

**Code Review scope.** Code Review no longer looks for errors that your compiler or type checker would catch. According to Anthropic's changelog, this focuses its comments on bugs that show up when the code runs.

**Code Review cost reporting.** The cost CSV in Code Review admin settings has a new "Pull request" choice. It produces one row for each pull request reviewed in the dates you select, and each row gives that pull request's review count and cost.